**If I ask Claude something in a shared Slack channel, does it automatically reach into the connectors on my own claude.ai account?**

Not automatically. In Claude Tag, a session in a channel works with the connections that an admin attached to that channel.

Your personal connectors, meaning the ones you added to your own claude.ai account and can see at `claude.ai/customize/connectors/yours`, can also be used in a channel under two conditions. Claude uses them there for your own tasks, and it does so only after you allow it. Until you give that permission, the channel session relies on what the admin attached.